An insurance firm's invoice extractor gets schema-shaped JSON from Claude Opus 5, and the team plans to move it to Claude Fable 5.2. Their organization already runs with customer-managed encryption keys (CMEK), and that setup changes the plan.

In a CMEK organization, Claude Opus 5 supports structured outputs and Claude Fable 5.2 doesn't. Both forms are unavailable: strict tool use, which is set with `strict: true` on a tool, and JSON outputs, which are set with `output_config.format`.

For each Messages API request the team moves to `claude-fable-5-2`, they take out `strict: true` and `output_config.format`. Checking the result then becomes the application's job: the extractor validates each response in its own code before it saves the invoice fields.